While tidying up groups, Elena removed the data team from the access list for Claude Code team memory by mistake. She wants to restore what they had, but she never wrote down their old permission.

The Claude Compliance API feed (`GET /v1/compliance/activities`) can supply it through the `claude_code_team_memory_acl_updated` activity, which records changes to RBAC (role-based access control) groups in that access list. Two optional fields describe the levels. `access_level` is the level granted when `action` is `"set"`. `previous_access_level` is the level the group had before the change, and on a removal it holds the access level that was removed, which is the value Elena needs.

The same field separates additions from updates, since both use `"set"`: `previous_access_level` is absent when the group was not previously in the access list.